A Slack channel where Claude has been busy can still show $0.00 in spend. That happens when a promotional credit covers the usage, because the per-channel breakdown on the Claude Tag usage page doesn't count credit-covered work. The page in question is `claude.ai/admin-settings/usage/claude-tag`, which otherwise lists Claude Tag spend channel by channel. List-price figures that do include the covered usage for the current month are at `claude.ai/analytics/claude-tag`, in the **List price** column of the **Spend by channel** table.